SSO enforcement on a Claude for Education account divides existing Claude users into two categories. The users concerned are those whose Free, Pro, or Team accounts use their university email. One category consists of users who are added to the university's single sign-on (SSO) application, and the other consists of users who are not added. Access to the existing accounts works differently for each category.